**Q: Attaching a repo to a scheduled task is just extra context, right? It shouldn't change what the Compliance API returns.**

It can change it considerably. Adding a repository in the scheduled task form is one way a user creates a Claude Code cloud scheduled task. Adding a GitHub event trigger or an API trigger in that form does the same, and these three are examples, not an exhaustive list.

The type of task determines coverage. For Claude Enterprise organizations, the Compliance API's remote session list returns cloud runs of Cowork scheduled tasks, but it omits most runs of Claude Code cloud scheduled tasks. A task with a repository attached will therefore mostly be missing from that list, although a run that belongs to a project in the new projects experience can be returned.